`project_id` is the single path parameter of the Claude Compliance API endpoint List project attachments. It is a string that identifies the project whose attached files and documents should be listed. Its value is the project ID in the form that the list endpoint returns it, for example `claude_proj_abc123`. With that example ID, the request line is:

```
GET /v1/compliance/apps/projects/claude_proj_abc123/attachments
```